# Where token counting runs on Claude Platform

Token counting is the Claude Platform feature that estimates how many input tokens a message contains before that message goes to Claude. Its endpoint is `/v1/messages/count_tokens`. The endpoint takes the same structured inputs used to create a message and responds with an `input_tokens` total.

## A Messages API feature

The feature belongs to the Messages API. Managed Agents does not offer token counting, so a developer who wants a count before sending a prompt gets it on the Messages API side.

## Platforms with full model coverage

On the Claude API, token counting works through the Messages API with all models. The same coverage holds on two AWS offerings, Amazon Bedrock and Claude Platform on AWS. It also holds on both Google Cloud offerings, Claude Models on Google Cloud (Anthropic managed) and Claude Models on Google Cloud (Google managed), and on Microsoft Foundry.

## The narrower case

One more platform is listed separately: Amazon Bedrock (bedrock-runtime). It differs from the entry called simply Amazon Bedrock in two ways. Only four models have token counting there: Claude Opus 4.6, Claude Opus 4.5, Claude Sonnet 4.6 and Claude Haiku 4.5. The count also comes from Amazon Bedrock's own `CountTokens` API.

Because the two Bedrock names look alike, a statement such as "Bedrock supports token counting for every model" is true only of the first. A developer on AWS has to know which of the two an application uses before assuming that a given model can be counted.